After school, a fifth-grade teacher has sorted the day's end-of-class slips into three piles and must decide what each pile does tomorrow. The Next Steps section of the ELA plan from Anthropic's `k12-lesson-differentiation` skill (anthropics/k12-teacher-skills) routes students by that exit ticket result:

- **Got it (exit ticket passes):** the plan connects these students to the forward standard or the upcoming lesson.
- **Almost there:** the plan gives a targeted small-group or conferring move and names the specific gap to address.
- **Needs re-teaching:** the plan gives a specific reteach strategy, or a Tier 2/3 flag if the gap is persistent.

The three labels match the buckets in the plan's Formative Check section, where lesson-specific criteria state what a student must produce to land in each one. The teacher sorts by those criteria and then follows the matching line.